**Q: Code review request: what should a complete session-creation call for Claude Managed Agents look like in Java, and how do I read the ID afterwards?**

Given an existing `agent` and `environment`, compare your version against this one:

```java
var session = client.beta().sessions().create(SessionCreateParams.builder()
    .agent(BetaManagedAgentsAgentParams.builder()
        .id(agent.id())
        .version(agent.version())
        .build())
    .environmentId(environment.id())
    .asyncTools(BetaManagedAgentsSessionAsyncToolsEnabledParams.builder().build())
    .title("Quickstart session")
    .build());
System.out.println("Session ID: " + session.id());
```

The builder names the agent by ID and version, attaches the environment by its ID, turns on async tools and gives the session a title. The new session's ID comes from `session.id()`. The agent must already exist, so `client.beta().agents().create(...)` has to run first, in setup rather than in the request path.